**Q: The Claude Enterprise MCP tunnel repair commands all say `mcp-tunnel`, but our install has a different name and we deploy with Kustomize. What do I change?**

Put your install name wherever `mcp-tunnel` appears, in every step and command, including procedures that the repair steps link to. Since Kustomize counts as a `kubectl apply` install, follow the Helm instructions wherever your tool has none of its own. Argo CD installs fall back to Helm in the same way.

Two more defaults hold unless a step says otherwise. Helm commands assume the file `values.yaml` and the name `mcp-tunnel`. Docker Compose commands are meant to run from the install's deployment directory.